To locate an API-run call in a trace, start from the period of `running` during which the call ran and look one level down. Claude Managed Agents (beta header `managed-agents-2026-04-01`) nests the call's OpenTelemetry span there when the session has async tools. A script can't be the parent, since scripts have no span. The parent is the turn span in which the call runs.